To turn a plain-language question such as "What are the names of all employees in the Engineering department?" into SQL, Claude needs the schema of the database, because the schema tells it how to translate the question. The prompt also has to carry the question itself and clear instructions about what the model is expected to do. Instructions, user query and database schema are the three ingredients of a good prompt named in "Text to SQL with Claude", a Claude Cookbook guide dated September 23, 2024.